A quality manager at a stamping plant dislikes the wording of a few labels in the setup file that her team's Claude plugin keeps, and she wants to rename them to match the plant's own vocabulary. In the Claude for Manufacturing plugin, from the anthropics/claude-plugins-official repository, that renaming is not allowed. The onboarding skill's reference file `config-profile.md` is the contract for the plant config profile, the stored record of how the plant is set up. Every other skill reads the profile by heading match, meaning it looks for an exact heading such as `## Plant context` or `### Systems`. For that reason the headings and field names are not editable per plant. She can change the values after the labels, such as the company name or the name of the ERP, but the labels themselves stay as `config-profile.md` defines them.